**Passing arguments to a headers helper script**

A headers helper script in Claude Desktop on 3P, which prints the auth header for a `managedMcpServers` entry, receives no arguments by default. To give it some, list them in order, each as its own string, in the entry's `headersHelperArgs` array. Empty strings are not allowed, and neither are arguments containing a control character, a percent sign or a double quote. Secrets must stay out, since other processes on the device can see the arguments and they also appear in the app log.